A runtime warning is the second way Tier 1 Model Context Protocol (MCP) SDKs surface deprecations under SEP-2596 (created 2026-04-17, Final), next to the mandatory API marker. Once the deprecating revision is released as Current, they SHOULD emit one when a deprecated feature is exercised, through the language's idiomatic mechanism. Examples include Python's `DeprecationWarning`, Node.js's `process.emitWarning`, or a configurable logger. The warning reaches developers who never read API documentation, and it is an observable signal that a conformance test can assert against.